`streamlit run app.py` starts the chat interface of Anthropic's example Claude customer support agent. The file `app.py` defines a `main()` function that builds the chat screen with Streamlit.

```bash
streamlit run app.py
```

Streamlit is a Python framework, so this interface exists in Python only. The calls to Claude sit elsewhere, in a `ChatBot` class that wraps the Anthropic SDK, and that class can be ported to any language.